Because one service principal serves all organizations on Claude Platform on AWS, a customer-managed encryption key (CMEK) policy needs a condition that ties the principal's access to workspaces in your own organization's AWS account. The calls Anthropic makes to the key send just the source ARN, so an `aws:SourceAccount` condition must not be added. The condition that does the job is `aws:SourceArn`, and it stays on both service principal statements.